A membership manager at a historical society asked Claude to summarize emails through the Gmail connector, then wondered what happened to the messages Claude had pulled in.

On Claude Team and Enterprise plans, a connector retrieves what is relevant at the time of the request, and whatever it retrieves becomes part of that conversation. The same rules then apply as for anything typed into the chat. It is not used for training by default. Other staff see it only if the conversation is shared with them. Admins reach it only through routes such as the Primary Owner's organization-wide data export, since they can't browse chats in the app. It is kept under the same retention as the conversation. The connected service, Gmail in this case, still handles the data under its own terms.